Priya is setting up a nightly job for a Claude Enterprise retailer that records which staff groups each company add-on is assigned to. Before she writes any code, she has to tell the administrator exactly what kind of key to issue her.

The job will call List Plugin Installation Settings, `GET /v1/organizations/plugins/{plugin_id}/installation_settings`, in the Claude API's Plugins API. The accepted credentials are:

- an Admin API key with the `read:plugins` scope or the `read:org_audit` scope
- a Compliance Access Key with the `read:compliance_org_data` scope

The Compliance Access Key carries a condition: `read:compliance_org_data` is accepted only while the Compliance API is enabled. If the Compliance API is off for the retailer, Priya should ask for an Admin API key with `read:plugins` or `read:org_audit`.